**`verifyWebhook(req)`: checking a Zoom webhook signature**

`verifyWebhook(req)` is the Node.js function that the partner-built Zoom plugin for Claude gives for verifying that a webhook request is from Zoom. It builds the message `v0:${timestamp}:${body}` from the `x-zm-request-timestamp` header and the request body, computes its hex HMAC-SHA256 with the webhook secret token, adds the prefix `v0=`, and compares the result with the `x-zm-signature` header.

```javascript
const crypto = require('crypto');

function verifyWebhook(req) {
  const signature = req.headers['x-zm-signature'];
  const timestamp = req.headers['x-zm-request-timestamp'];
  // Prefer raw body bytes captured by your framework to avoid JSON re-serialization mismatches.
  const body = req.rawBody ? req.rawBody.toString('utf8') : JSON.stringify(req.body);
  
  const message = `v0:${timestamp}:${body}`;
  const hash = crypto
    .createHmac('sha256', WEBHOOK_SECRET_TOKEN)
    .update(message)
    .digest('hex');
  
  const expectedSignature = `v0=${hash}`;
  
  return signature === expectedSignature;
}
```